**Filled-in service catalog entry: Claude Fable 5.2**

An internal platform team keeps one record per model that engineers may call. This is the completed record for Anthropic's Claude Fable 5.2.

**Lifecycle.** Anthropic released the model on November 9, 2026. Its status is Active (latest). Retirement will come no sooner than November 9, 2027. That date is the earliest possible retirement, so record it as a lower bound.

**Where it runs, and the identifier to send.**

| Platform | Model ID |
| :-- | :-- |
| Claude API | `claude-fable-5-2` |
| Microsoft Foundry | `claude-fable-5-2` |
| Claude Platform on AWS | `claude-fable-5-2` |
| Claude Models on Google Cloud (Google managed) | `claude-fable-5-2` |
| Claude Models on Google Cloud (Anthropic managed) | `claude-fable-5-2` |
| Amazon Bedrock (bedrock-runtime) | `global.anthropic.claude-fable-5-2` |

Reviewer's remark: two rows involve AWS, and they take different strings. Amazon Bedrock (bedrock-runtime) is the only platform with the longer `global.anthropic.` form. Claude Platform on AWS uses the short ID.

**Rates for chargeback.** Prices are per million tokens (MTok). Prompt caching has separate rates for writing to the cache, which vary with the cache duration, and for reading from it.

| Billing line | Price per MTok |
| :-- | :-- |
| Input | $8 |
| Output | $40 |
| 5-minute cache write | $10 |
| 1-hour cache write | $16 |
| Cache read | $0.20 |

Reviewer's remark: an output token costs five times as much as an input token. A 1-hour cache write costs double the input price, and a 5-minute write costs $2 more than plain input. The $0.20 read price is Claude Fable 5.2's own figure, so look up the read price afresh for every other model's record.